Priya runs a support team, and she is tired of retyping the same request in Slack: her weekly numbers keep arriving as paragraphs when she wants rows and columns. She assumed a fix meant filing a ticket with IT.

With Claude Tag (Claude working in Slack channels), any channel member can change this kind of behavior just by telling Claude, and no admin is involved. Priya can say "remember for this channel: post reports as a table". The same route covers chattiness ("ask before posting anything longer than a screen"), thread following ("stay quiet in this thread unless someone tags you"), and scheduled work ("every morning at 9, post a digest of open threads").

These changes are saved to channel memory, the facts Claude keeps while working in a channel. To check that one stuck, Priya asks "what do you remember about this channel?" and corrects anything wrong.